**Q: I've never built a hiring plan before and my boss wants one. How does the org-planning skill in Anthropic's HR plugin break the problem down?**

The org-planning skill, part of the human-resources plugin in anthropics/knowledge-work-plugins, frames the work along four planning dimensions. Headcount asks how many people are needed, in what roles and by when. Structure covers reporting lines, span of control (how many direct reports a manager has) and team boundaries. Sequencing asks which hires are most critical and what the right order is. Budget covers headcount cost modeling and trade-offs. A hiring plan for your boss touches all four: the roles and dates, where the new people report, who gets hired first and what it costs.